Class, interface and function maps form part of the evidence used to validate the Android material in the Zoom plugin for Claude, a partner-built plugin in anthropics/knowledge-work-plugins on GitHub. They came from four named reference pages, `index.html`, `annotated.html`, `classes.html` and `files.html`, along with the pages matching `functions*`. The plugin's Meeting SDK Android Guide, its file on Zoom Meeting SDK integration for Android, describes these maps as included in its API reference snapshot.